Keywords get three tools in one Claude marketplace plugin for research on public companies. Going by the names, one lists keywords, one creates a keyword and one updates a keyword:

```
list_keywords
create_keyword
update_keyword
```

This trio appears on the claude.com listing for Quartr, which calls itself the first-party data layer for institutional finance.